More than 60% of a workforce of 83,000 was using Claude at Salesforce, and access was still being widened: the company was making two products, Claude Code and Claude Enterprise, available to every developer and knowledge worker as its preferred AI assistant and productivity tools. Those adoption details come from the Anthropic case study originally published Oct 26 2026 under the title "Re-engineering how a global enterprise builds itself."